Updating a worker agent in Claude Managed Agents (beta) does not change which version a coordinator uses when the coordinator lists that worker in its configuration. A second update is needed, this time on the coordinator. That `agents.update()` call has to resend the list that contains the worker, with the new version named or with no version named. The rule covers both `subagents.predefined_agents` and `workflows.predefined_agents`.